An engineer building a Windows kiosk for a museum's remote guided tours cares about only two events: a visitor arriving and a camera turning on. He asks whether he can write those two handlers and skip the rest.

He cannot. According to the delegate reference in the Zoom plugin for Claude (anthropics/knowledge-work-plugins, Windows Video SDK files), all 80+ methods of `IZoomVideoSDKDelegate`, the event callback interface of the Zoom Video SDK, must be implemented, even if empty. The reference notes that the callback count has grown significantly in SDK v2.4.x, with additions for subsessions (breakout rooms), broadcast streaming, whiteboard, RTMS (real-time media streams) and enhanced annotation support.

For events his kiosk ignores, an empty body is enough:

```cpp
void onHostAskUnmute() override {}
void onCameraListChanged() override {}
```

He fills in the two methods he needs and leaves every other one present with an empty body.